**Wait and reread, or scan again?**

Rereading a plugin version comes before any other step when its content scan could not run or the result is missing only for the moment. The Plugins API labels that case `scan_unavailable`. A fresh scan is the answer when the earlier one never finished or its result is no longer available, which the API labels `scan_did_not_finish`. Both labels are found in `content_scan.reason` when `status` is `errored`. Should the same files be scanned anew and return the identical error and `reason`, the matter goes to support and the files are not uploaded again.